After reorganizing his Claude Code plugin, Rashid listed one new command file in the manifest and found that his older commands no longer loaded. He also tried pointing the plugin at a whole folder of agents, which wasn't accepted.

Both results follow from how `.claude-plugin/plugin.json` treats these keys. `commands` replaces the default `commands/` scan, so every command he wants must be covered by it. It accepts flat `.md` command files, directories of them, or an object mapping each command name to `source` or `content`. `agents` replaces the default `agents/` scan too, but takes only agent `.md` files, never directories.

```json
{
  "name": "deploy-tools",
  "commands": {
    "status": { "source": "./commands/status.md" },
    "about": { "content": "Explain what the deploy-tools plugin provides." }
  },
  "agents": ["./agents/reviewer.md"]
}
```